A product designer never opens a terminal. She works in the Claude Desktop app, and when the company announces new rules for its coding tool, she assumes they are meant only for the developers down the hall. She asks the help desk to confirm.

The help desk cannot, if the rules come from the HIPAA settings example in the anthropics/claude-code repository. Its settings file, `settings-hipaa.json` deployed as `managed-settings.json`, reaches beyond Claude Code. It also governs local sessions in the Code tab of Claude Desktop and, by default, Cowork.

Her local sessions in those places therefore fall under the file too. The example requires Claude Desktop v2.19675.0 or later for the Code tab and Cowork. For the details of what the keys change in Cowork, the README points to a page titled "Check which Claude Code managed settings apply in Cowork".